**Self-check quiz: Sign in with Claude in mobile apps and chatbots**

These questions cover the beta sign-in service. Steps 3 to 5 are the code exchange, ID token validation, and account creation or linking.

**1. A phone app's HTTPS redirect URI loads in the browser rather than launching the app. What does your server do?**
It drops the code and redirects to an error page.

**2. The app is a public client. Where do Steps 3 to 5 happen? And for a confidential client?**
A public client does them in the app. A confidential client's app passes the code, code verifier, `nonce` and redirect URI to your back end, which does them and returns your session in the response body, not in a cookie.

**3. Why does a confidential client's app put the authorization values in the URL?**
A pushed authorization request would need the client assertion (the JWT that authenticates the client), and the app doesn't hold it.

**4. The app opens your login page instead. What must that page be?**
The app's OAuth server, as RFC 8252 describes. It hands over only a single-use code, only by redirecting to a registered URI received on the device and matched exactly, apart from a local URI's port. If an HTTPS URI opens in a browser, its server discards the code and redirects to an error page.

**5. What remains the app's job on that route?**
Sending its own `state` and code challenge, checking `state` afterward, and redeeming the code with its verifier. The bans on pasted callbacks and on starting where the callback can't reach the device still hold.

**6. Can a chatbot send users a tokenized link to a sign-in page?**
No. A chatbot mustn't start sign-ins, and neither may a page that identifies its user by a forwardable URL token or code.